**The cost of the first request after changing models**

Right after a Claude Agent SDK session moves to a different model, the next request processes the entire conversation again without any cached portion, charged at the rates of the model you switched to. The reason is that every model has its own prompt cache, so what the earlier model cached is not reused. Expect this whenever you call `set_model()` on Python's `ClaudeSDKClient` or `setModel()` on a TypeScript session object in the middle of a streaming-input conversation.